Colorado Privacy Act rulemaking can be followed on the Colorado Attorney General's press release page, and it is also published via the SOS. Oversight of the Virginia Consumer Data Protection Act (VCDPA) shows up among the Virginia Attorney General's news releases. Part 500 cybersecurity matters, along with enforcement and regulations, appear on the press release page of the New York Department of Financial Services (NYDFS). This mapping of topic to regulator is given in the Regulatory Source Catalog, a reference file of the reg-feed-watcher skill in Anthropic's regulatory-legal plugin (claude-for-legal).